The Claude for Manufacturing access ladder, at Tier 2 (community or third-party MCP servers), includes two checks on how and where a server operates. One is transport, either local `stdio` or remote, which matters because a `stdio` server only reaches the session while the machine running it is on. The other is where the server runs and who hosts it: the customer's machine, the customer's server, or the publisher's cloud. That answer decides who sees the data.